**Q: Our migration to a newer Claude model passed the eval on one of the first cheap settings we tried. Now my manager asks how much quality we left on the table, and I have no idea. How should I have planned for that?**

A cost-focused walk across model × effort combinations never runs the expensive corner by construction, so an early pass leaves the quality ceiling unmeasured. That number is usually wanted once. Get it with a single quality-reference run: either the top tier at high effort, or the frontier tier above your grid at low effort. Declare it as one cell outside the cost walk and mark it that way in the plan. You can skip it when the budget is tight.